**I've got a Managed Agent that greets me like a stranger every new session, and it's getting old. Is there a hands-on exercise that shows how to fix that?**

*Agents That Remember* begins from that situation. This Code with Claude workshop, in `agents-that-remember/` of anthropics/cwc-workshops, starts with a Managed Agent that visibly forgets everything across sessions and then layers in memory primitives one at a time. First comes a memory store, which gives persistence across sessions. Next comes the Dreaming Service, which consolidates past transcripts. The workshop describes the progression as going "goldfish to colleague" in 45 minutes.